**Can a write that gets cut off halfway leave junk in `media/`?** *Just wondering what happens on the unhappy path with EFS and our S3 bucket.*

Yes. In a customer-owned Amazon S3 bucket for Enterprise Frontier Safeguards (EFS, in beta), an interrupted write or a repeated one can leave objects under `media/` that Anthropic no longer tracks. Those orphans stay encrypted. A monthly cleanup looks for them, but it can leave them where they are, so don't count on it to catch every one. No lifecycle rule in the setup files deletes them either. While a workspace uses the bucket, leave them untouched. Your Anthropic account team is the contact if you can't keep them, unless you're deleting the storage destination.